**Identifier formats in the `usage_report` example response**

`organization_id`, `rbac_group_id`, `slack_channel_id` and `claude_tag_user_id` take these forms in the example response of `GET /v1/organizations/analytics/usage_report`, the Claude API's legacy token usage report for Claude Enterprise organizations:

```json
"organization_id": "org_013FP9SaFPBg7Kw7fetjn6cF"
"rbac_group_id": "rbac_group_012rppKaSVsmTo6NqRDXQXNF"
"slack_channel_id": "C0123ABCDEF"
"claude_tag_user_id": "U0123ABCDEF"
```

`claude_tag_user_id` relates to Claude Tag, the Claude product in Slack, and holds a Slack user ID, not a claude.ai user ID. The report requires the `read:analytics` scope, and new integrations should use `GET /v1/organizations/analytics/usage` instead.